Marta wrote a test for a model type in Anthropic's C# SDK and is deciding where to save the file. The test project has a folder that seems to match by name, and it looks like the natural home.

In the anthropic-sdk-csharp repository, hand-written tests go outside the `Services/` and `Models/` folders. The one exception is the `*MultiClientTest` wrappers, classes that subclass the generated service tests, which do belong there. The CLAUDE.md guide gives the reason: the `detect-breaking-changes` check compiles `main`'s copies of those two folders, not the copies on the branch. If Marta's test lived in `Models/` and a later change stopped it from compiling, nobody could fix it on a branch. She places her file elsewhere in the test project.